**Q: Given a tunnel object from the Claude API, how can I tell when it was made and whether it has been archived?**

Two timestamp fields on the `BetaTunnel` object, which represents an MCP tunnel, answer that. `created_at` is an RFC 3339 datetime string giving the moment the tunnel was created, in a form such as `2019-12-27T18:11:19.117Z`. `archived_at` uses the same format for the moment the tunnel was archived, and it is null if the tunnel is not archived.

To test for archiving, check whether `archived_at` is null, and let your parser accept null for that field. The Tunnels API, including `POST /v1/tunnels`, is in research preview and requires the `anthropic-beta: mcp-tunnels-2026-06-22` header.